**Q: We're on Claude Opus 4.5 and already set `budget_tokens`. Can we use effort too, or is it one or the other?**

You can use both together. Among the models whose only thinking mode is extended thinking, Claude Opus 4.5 is the single one that supports the effort parameter. On that model, effort works side by side with `budget_tokens`, the token budget for thinking.

Set them in order. First choose the `output_config.effort` level that suits the task, since effort controls how much work Claude Opus 4.5 puts into the entire response. After that, size the thinking budget according to how deep the reasoning has to go for that task.